**No cache loss in 69 trials of two request changes**

Everything cached by the preceding request was read back in each of 69 trials that Anthropic ran on the Claude Messages API on October 21, 2026. Conversations had one-word replies and held 5,000 tokens (Claude Haiku 5.5, Claude Sonnet 5.5, Claude Opus 5.5, Claude Fable 5.1) or 100,000 tokens (the same models except Claude Fable 5.1). Fifteen trials sent a system message with no beta header. The other 54 checked something that a first per-message effort change may involve: sending a beta header for the first time mid-conversation.